**A lookup that never matches the job table**

A moving company's quote assistant calculates long-distance estimates in the background. Reading Claude's thinking, Temperance spots a short marker beside one estimate and searches for it in her job table, which is keyed by tool call `id`. Nothing matches.

No match should be expected. With async tools on the Claude API, where a slow custom tool is answered as running and finished later, the text that the API adds to results gives each async call a short reference. That reference is not the call's `id`. Only Claude uses it, and the application doesn't send or parse it. She keeps pairing results with calls through `tool_use_id`.

The reference can appear in Claude's responses or thinking, so customers who can read them can see it. It also doesn't prove that a result is real, which means an estimate quoting it deserves no extra trust.